A veterinarian's inbox fills with supplier promotions and minor notices that hide the messages she cares about. She hesitates to throw them away, because now and then she needs to look one up later.

The Superhuman Mail plugin, listed in the Claude marketplace as an email and calendar assistant for Gmail and Outlook, includes a feature called Auto Archive. Its listing says Auto Archive "Moves low-priority emails out of your inbox without deleting them." Both halves of that sentence answer her concern: the low-priority mail leaves the inbox, and it is kept instead of being deleted. Auto Archive is one of three features that the listing offers for staying on top of email. The other two are Auto Labels, which separates what needs a reply from what is FYI, and Auto Drafts, which drafts replies in the user's voice.